**Which surface suits a quick question in Claude Desktop on 3P**

Someone who only wants a fast answer or a first draft has no need to grant folders or use a code-execution environment. Claude Desktop on third-party (3P) gives those two things to tasks and Code sessions. For the lighter kind of work it offers Chat, where the tool set is kept small on purpose and the rest of the machine stays out of Claude's reach.